**Q: In Anthropic's small-business plugin, when is Claude allowed to start making Canva designs for my social posts?**

Only after you approve the calendar. The social-content-engine skill, part of the small-business plugin in the anthropics/knowledge-work-plugins repository, has a calendar approval step called Checkpoint 1. The skill's gotchas file, its list of common failure modes, tells Claude to present the calendar table first and wait for an explicit "looks good" from the owner before making a single Canva API call.

The file's bad example does the reverse. Claude receives the brief, immediately calls `POST /autofills` for all 12 posts, and presents designs before the owner has agreed on the schedule.